`QUICKDESIGN_SUPABASE_URL` is an environment variable of the QuickDesign CLI (`@quickdesign/cli`) that overrides the Supabase REST base. Left unset, the CLI uses the production project. Its scope is narrow, since only the `design` subcommands use it. Those are the commands that list, fetch, download or archive a user's saved creatives, such as `quickdesign design list --limit 10`.